# One Name, Four Formulas: Click-Through Rate Across Channels

The performance-report skill in the marketing plugin of Anthropic's knowledge-work-plugins repository defines click-through rate (CTR) separately for each channel, and the formulas are not identical.

| Channel | CTR formula |
|---|---|
| Email | Unique clicks / emails delivered |
| Social | Link clicks / impressions |
| Paid | Clicks / impressions |
| Organic search | Clicks / impressions in search results |

Email CTR has a 2-5% benchmark and shows content relevance and call-to-action effectiveness. Its companions are open rate (unique opens / emails delivered, 15-30%, reflecting subject line and sender) and click-to-open rate (unique clicks / unique opens, 10-20%, reflecting content quality among openers).

On social media, the denominator depends on the metric. Impressions count how many times content was displayed, while reach counts the unique users who saw it. CTR uses impressions. Engagement rate, (likes + comments + shares) / reach, which shows content resonance, uses reach, as does share/repost rate, shares / reach, which shows virality and advocacy.

Paid CTR sits beside five other formulas: cost per click is total spend / clicks, cost per mille is cost per 1,000 impressions, conversion rate is conversions / clicks, cost per acquisition is total spend / conversions, and return on ad spend is revenue / ad spend.

Organic CTR shows how effective titles and meta descriptions are. The organic conversion rate differs from the paid one, dividing organic conversions by organic sessions. The other SEO metrics are organic sessions, keyword rankings, pages indexed (crawlability and site health), domain authority (a third-party authority score), backlinks, page load speed (time to interactive) and top entry pages.